Something still holds a connection at a solar installer whose quoting agents run on Kubernetes. The dispatcher, sandbox pods, and servers of self-hosted Claude Managed Agents are stopped for a restore, but PostgreSQL rejects the swap because a database is in use. The company puts a connection pooler in front of PostgreSQL.

The administrator looks at `pg_stat_activity`, which lists the open connections, and closes the ones it shows, such as the pooler's. Then each statement that failed is run again, as a database administrator connected to the `postgres` database:

```sql
ALTER DATABASE <database> RENAME TO <database>_upgraded;
ALTER DATABASE <database>_restored RENAME TO <database>;
```

The rerun covers the statements that failed, so if the first rename went through and the second didn't, the second is the one to repeat. With both done, the next step is `ANALYZE;` on `<database>` as `<role>`.